An event planner asks about a venue change and the search returns a chat message, an email and a document that all mention it. Are these three pieces of news, or one piece of news that appeared three times?

The knowledge-synthesis skill in Anthropic's enterprise-search plugin gives Claude five signals that results from different sources are about the same thing. The text is the same or very similar. The author or sender is the same. The timestamps fall within a short window, meaning the same day or adjacent days. The results refer to the same entity, such as a project name, a document or a decision. One source references another, with phrases like "per the email" or "see the doc."

If the planner's colleague sent both the message and the email on consecutive days, and the document says "per the email," several of these signals point to a duplicate.